When the Datadog API answers `403`, three common explanations are worth checking. The key may be missing a role-based access control (RBAC) permission: `logs_read_data`, `monitors_write` or `incidents_read`. An org-scoped key may be in use in the wrong org. Or a read-only user may be attempting a mutation. The role matters because an application key carries the role of whichever user created it, according to the `datadog-api` skill's reference in the datadog plugin of Anthropic's claude-tag-plugins repository.